`git push` to GitHub fails in a Claude Cowork task where `github.com` is download-only, which is the case unless **Which sites to allow** is **Any website**, **Domain allowlist** is **All domains**, or the organization uses its own model provider. The command prints:

```text
remote: Cowork blocked this request: only git clone, git fetch and plain downloads from GitHub work here, not git push, other uploads or Git LFS. To push or upload, use a terminal on your own computer.
```

Run the push yourself from a terminal on your computer.